Seeing skills ordered by their estimated token count became possible in Claude Code with release 2.1.111, where pressing `t` inside the `/skills` menu toggles that sort. The release also covered users who wanted Claude Code's look to follow whether their terminal is in dark or light mode. That choice appears under `/theme` with the name "Auto (match terminal)".